`profit_loss_quickbooks_account` is the QuickBooks tool that the business-pulse skill in Anthropic's Small Business plugin uses for month-to-date revenue. The skill's `data_sources.md` file warns about three top-level fields in its response: `totalExpenses`, `grossProfit` and `grossProfitMargin`. According to that file, they report 0 / 100% against real rows, which it describes as a defect in the response shape. Claude is therefore told never to read them, and to take income and expenses from the report rows or from `monthlyBreakdown`.